**Q: Reviewing the Zoom plugin's In-Client OAuth backend. I believe a mismatched `state` gets rejected with a 403 before any call goes out to Zoom. Is that accurate?**

That's accurate. For CSRF protection, the `/api/auth/token` endpoint in the In-Client OAuth example (partner-built Zoom plugin, Anthropic's knowledge-work-plugins repository) compares the `state` it receives with the one stored in the session, and it does so before exchanging the authorization code:

```javascript
const { code, state } = req.body;

// Validate state (CSRF protection)
if (state !== req.session.state) {
  return res.status(403).json({ error: 'Invalid state' });
}
```

If the values differ, the handler returns HTTP 403 with the error 'Invalid state' and stops. The `state` is a random value that the backend created and saved to the session in `/api/auth/challenge`.